AWS organization policies are the third thing to examine when **Test setup** says Anthropic could not assume the verify role for an Enterprise Frontier Safeguards (beta) bucket on Amazon S3. Look at them after confirming two things: the AWS setup completed with the **Connect storage** dialog's file or values, and the dialog's command ran exactly as shown. Just one policy refusing Anthropic can account for every failed check. When a policy is the cause, leave the setup files unchanged.